**Which models can write past the usual ceiling?**

A documentation agency regenerates very long equipment manuals overnight and lets each client pick a Claude model. The developer needs an allowlist so that the "extra-long output" checkbox appears only where it works.

The feature behind that checkbox is the `output-300k-2026-03-24` beta header, which raises the output limit to 300k tokens on the Message Batches API. It is supported for these models:

- Claude Opus 5.5, Claude Opus 5, Claude Opus 4.8, Claude Opus 4.7, Claude Opus 4.6
- Claude Sonnet 5.5, Claude Sonnet 5, Claude Sonnet 4.6
- Claude Haiku 5.5

Claude Fable 5.2, Claude Opus 5.6, and Claude Sonnet 5.6 are not among those nine, so they stay off the allowlist. The checkbox should also route jobs through batches, since the raised limit is a Message Batches API beta and not a synchronous Messages API limit.